**`wrkspc_` IDs have no role in Claude Tag**

`wrkspc_` starts the ID of a Claude Platform workspace, which is unrelated to the Slack workspace IDs that the Claude Tag API works with. Nothing in Claude Tag belongs to a Claude Platform workspace, so the API ignores the `anthropic-workspace-id` header as well. The separation is broad: Claude Tag is a claude.ai product with no relation to the Claude Console or to Claude Platform organizations, workspaces and API usage. The Claude Tag API is in beta and serves Claude Enterprise organizations only.